**Q: I DM'd Claude in Slack and saw "Claude in Slack is not available for your organization". When I went back to show my admin, it wasn't in the conversation. Did I imagine it?**

You didn't. That message appears when restricted compliance settings, such as Zero Data Retention (ZDR), block Claude Tag for the organization. It shows up in three places: a DM with Claude, the Claude app's **Home** tab, and Slack's assistant panel. In a DM and in the assistant panel, it is shown only to you and isn't kept in the conversation. The **Home** tab continues to show it, so look there to find it again. Channel mentions get different wording: "Claude isn't available for organizations with restricted compliance settings."